**Q: Why does Linked billing setup have me configure identity twice? Client authentication and a federation rule look like the same thing to me.**

They answer different questions for different servers. In the Linked billing beta on Claude Platform, client authentication covers `auth.claude.com`, Anthropic's authorization server: it proves that a request sent there comes from your OAuth app. Your back end does this with a client assertion, a short-lived JWT from your identity provider.

The federation rule belongs to the operator service account, the non-human account that bills your linked customers. That rule is what lets your back end call the Claude API as the service account. The two settings are separate, so finishing one doesn't configure the other, and your app needs both.